The data team at a retail chain calls its SQL instructions for Claude `sql-style`, but Joaquín, the team's manager, would like a friendlier label to identify them. He asks what he can set and whether he can reword it later.

In the Anthropic Terraform provider, the `anthropic_beta_skill` resource manages a Claude skill, a directory of files with a `SKILL.md` at its root. Its optional `display_name` is a single-line label of at most 255 characters. When it is left out, it defaults to the `name` in `SKILL.md`. Joaquín's label takes one line in the resource:

```terraform
display_name = "House SQL style"
```

Rewording it later is costly. Changing `display_name` replaces the skill, which deletes every published version. He therefore settles the wording with his team before the first apply.